**Q: I tweaked my system prompt halfway through a conversation and the Claude API returned a 400. Why would a prompt edit break anything?**

You likely failed the prefix check. On models with preserved thinking (Claude Fable 5.2 and 5.1, Mythos 5.2 and 5.1, Opus 5.6 and 5.5, Sonnet 5.6 and 5.5, and Haiku 5.5), changing the system prompt, the tools, or an earlier message can invalidate the thinking that comes after the change. The request then fails the check and can be rejected with a 400 error.

Treat the conversation as append-only. When tools, instructions, or other context need updating, resend everything you already sent without edits and add the update at the end of the conversation. That update also has to stay in place on later requests.